Yoga instructors on Devon's fitness platform want to save each live class so that members can watch later, and they want to skip the water break in the middle.

Devon's app uses the Zoom Video SDK for Web, where `RecordingClient` controls cloud recording. The API reference in the partner-built Zoom plugin (repository anthropics/knowledge-work-plugins) lists four methods, all returning `ExecutedResult`. `startCloudRecording()` begins the recording and is marked as a host action, so Devon shows that button to the instructor who hosts the session. `pauseCloudRecording()` and `resumeCloudRecording()` bracket the break, and `stopCloudRecording()` ends the recording.

Two events keep the on-screen indicator accurate. `recording-change` fires when the recording state changes and carries `{state: RecordingStatus}`. `individual-recording-change` concerns individual recording and carries `{state, userId?}`, where `userId` is optional. Devon listens for both with the `VideoClient` method `on(event, callback)`.